**When Cowork executes code locally, what can it touch? Whole disk? Open internet?**

Three boundaries apply when Claude Cowork runs code on your computer. First, the code runs inside an isolated virtual machine. Second, file access is scoped: Cowork reads and writes only in the folders you connect, so it doesn't get the whole disk. Third, network access follows your egress settings, meaning the settings that govern outbound traffic. Cowork is the agentic task feature of the Claude Desktop app, offered on paid plans (Pro, Max, Ultra, Team, Enterprise) for macOS, Windows and Linux (beta). These limits describe code executed on your own machine; in the new Claude experience, where the message box shows no "Chat" and "Cowork" options, tasks run in the cloud.